Ngozi volunteers as the webmaster for a community theater and has one afternoon to look for the usual mistakes that shut out visitors with disabilities. A short checklist exists in the accessibility-review skill, which belongs to the Design plugin in Anthropic's knowledge-work-plugins repository and audits pages against the WCAG 2.1 AA accessibility standard. The skill names eight common issues:

1. Insufficient color contrast
2. Missing form labels
3. No keyboard access to interactive elements
4. Missing alt text on meaningful images
5. Focus traps in modals
6. Missing ARIA landmarks
7. Auto-playing media without controls
8. Time limits without extension options

On the theater's site, Ngozi can check the show trailer against item 7, the seat-hold countdown against item 8, the newsletter pop-up against item 5 and the cast photos against item 4.